Twinkle Hub refreshes its government open data daily behind automated quality gates, according to its listing in the Claude marketplace. The listing names three conditions that halt the pipeline: an upstream source breaks, it returns an implausible row count, or it changes structure. In any of these cases the pipeline stops rather than publish bad data.